A property-management firm has a maintenance-request tool server, and its developer wants to know whether that server rejects a token addressed to some other server. He is considering standing up a second server just to produce such a token.

A settings change does the job when Keycloak is the authorization server for a self-hosted Claude Managed Agents deployment's workload authorization grants. Each client scope in the realm has an **Audience** mapper holding the MCP server's URL in **Included Custom Audience**. Change that URL in every scope's mapper, then have the test agent call a tool from a new session, with a vault credential that has every scope. The session's deployment log must have `did not accept`.

This URL change covers the test with another audience. Put the exact URL back afterward and confirm that the same call works in another new session. Run it while no agent works, since the change can stop any agent.